In a text adventure game with a Go backend, Claude narrates and acts through tools. The lockpick action should exist only after the player finds a lockpick, and it should vanish when the pick breaks. Today the developer tears down the loop and rebuilds it with a new tool list each time the inventory changes.

The beta tool runner in the Claude API's Go SDK, which runs the tool use loop automatically, can change its tools mid-run. `AddTools(tool)` makes a tool available and `RemoveTools(tool)` takes one away:

```go
runner.AddTools(lockpickTool)
// later, when the pick breaks
runner.RemoveTools(lockpickTool)
```

Both methods depend on a beta flag: `anthropic.AnthropicBetaInlineTools2026_09_15` has to be in `Betas`. With that value in place, the game keeps a single runner going while the set of actions follows the player's inventory.